Comparable-sales research at an appraisal firm is slow, since Claude reads county listing pages one at a time. The developer wants to let it run small scripts in the page, and the browser's container currently has unrestricted internet access.

The beta browser toolset in the Claude Python and TypeScript SDKs has a member for this, `javascript_exec`, which is off by default. It should stay off until the network is restricted, because a script can send the page's content to any address that the browser can reach. The URL policy doesn't cover that traffic, as it checks only the URL in a `navigate` call.

The precondition is a set of egress rules, enforced by the container's network, that allow outbound connections only to the hosts the task needs, here the county sites. Once those rules hold, enabling `javascript_exec` also requires a `confirm` callable.